**The process-letter Skill in the Investment Banking Plugin**

Anthropic's GitHub repository anthropics/financial-services contains an Investment Banking plugin, and one of its skills is process-letter. The skill drafts process letters and bid instructions for sell-side M&A processes, meaning sales of a company run on behalf of the seller. Its scope takes in three areas: instructions for the initial indication of interest (IOI) that a buyer submits in the first round, procedures for final bids, and the logistics of management meetings.

Work in the skill follows five steps. The first determines which type of letter is needed. The second covers drafting the initial process letter or the IOI instructions. The third deals with the final bid or second round letter, and the fourth with the management meeting invitation. The fifth step produces the output.

That output is a Word document (.docx) with professional letter formatting and a placeholder for the firm's letterhead. A track changes version accompanies it so that the client can review the text.

The skill states a reason for care in drafting: process letters set the tone for the entire deal, so they should be clear, professional and organized. It also tells Claude to always include the evaluation criteria, on the grounds that buyers want to know how they will be judged.